A developer with a Zoom integration idea may want four things before writing code: a workable build plan, a delivery sequence split into phases, a list of risks, and advice on what to do next. Those needs are what the partner-built Zoom plugin, published in Anthropic's knowledge-work-plugins GitHub repository, addresses with its skill named plan-zoom-integration. The result is an implementation plan in which architecture, auth, and delivery milestones are laid out for the idea.